A fleet-tracking platform has a house rule: all outbound requests go through the team's own transport code, and OkHttp isn't on the dependency list. An engineer adding Claude-generated route summaries assumes she will have to call the API by hand and give up typed requests.

The `anthropic-java-core` artifact of the Anthropic Java SDK fits her case. It contains the core SDK logic and does not depend on OkHttp. It exposes `AnthropicClient` and `AnthropicClientAsync`, along with their implementation classes, and all of them can work with any HTTP client.

To connect it to the team's transport, she declares `anthropic-java-core` in place of `anthropic-java` and writes a class implementing the `HttpClient` interface. She then constructs `AnthropicClientImpl`, or `AnthropicClientAsyncImpl` for asynchronous use, with that class. `AnthropicOkHttpClient` won't be available, since it belongs to the separate `anthropic-java-client-okhttp` artifact.